**Module `anthropic::types::beta::sessions::events`**

This module of the Anthropic Rust SDK holds the event types for sessions in Claude Managed Agents, a beta feature reached through `client.beta()`. `BetaManagedAgentsStreamSessionEvents` is what a stream yields, and `BetaManagedAgentsEventParams` is what your program sends, wrapped in `EventSendParams`. The other three types describe message content, a tool call's evaluated permission and your answer to a paused call.

```rust
use anthropic::types::beta::sessions::events::{
    BetaManagedAgentsAgentEvaluatedPermission, BetaManagedAgentsAgentMessageContentBlock,
    BetaManagedAgentsEventParams, BetaManagedAgentsStreamSessionEvents,
    BetaManagedAgentsUserToolConfirmationResult, EventSendParams,
};
```